**Q: What should I have figured out before I create the file for a slash command, and what does creating it involve?**

In the workflow from Anthropic's command-development skill for Claude Code (plugin-dev toolkit), the design step comes first and has three parts: define the command's purpose and scope, determine the required arguments, and identify the needed tools.

Creating the file is the second step, also in three parts: choose an appropriate location, create a `.md` file with the command's name, and write a basic prompt. The skill names three locations: `.claude/commands/` for project commands shared with a team, `~/.claude/commands/` for personal commands, and `plugin-name/commands/` for plugin-specific ones. Frontmatter is a separate, third step.